# Lecture notes: token lifetime in SPIFFE federation with the Claude API

## Two clocks, two owners

A JWT-SVID is the signed token that proves a SPIFFE workload's identity to the Claude API under Workload Identity Federation. Two separate numbers govern how long it may live.

| Number | Set in | Default |
|---|---|---|
| JWT-SVID lifetime | SPIRE Server's `default_jwt_svid_ttl`, which a registration entry can override | 5 minutes (`"5m"`) |
| Maximum accepted lifetime | The federation issuer registered with Anthropic | 1 hour |

The first number must never be larger than the second. Anthropic's token-exchange endpoint refuses an identity token whose lifetime is above the issuer's configured maximum. The rule covers per-entry overrides as well as the server default, so a correct `default_jwt_svid_ttl` does not protect a workload whose entry asks for more. It also covers every SPIFFE implementation. A commercial issuer faces the same ceiling that SPIRE does.

## Living with five minutes

A token this short has to be rotated continuously. spiffe-helper, a utility that runs next to the workload, does that job in a loop. It connects to the SPIRE Agent socket, requests a JWT-SVID for a chosen audience, saves it to a file, and requests a new one before the old one expires.

```text helper.conf
agent_address = "/run/spire/sockets/agent.sock"
cert_dir      = "/var/run/secrets/anthropic.com"
daemon_mode   = true

jwt_svids = [{
    jwt_audience       = "https://api.anthropic.com"
    jwt_svid_file_name = "token"
}]
```

Three points about this file deserve attention:

1. `daemon_mode = true` restates the default, since the helper already runs as a daemon.
2. The audience for Anthropic is always `https://api.anthropic.com`.
3. The token file is created under `cert_dir`, so the application finds it with `ANTHROPIC_IDENTITY_TOKEN_FILE=/var/run/secrets/anthropic.com/token`.